**Q: Checking my understanding of the merchant portal in the commerce-agents retail example: if I type "approve" in chat, the staged restock still doesn't go live until I click something on its card. Correct?**

Correct, with the default settings. In the anthropics/commerce-agents retail example, a staged merchant change, such as a restock, listing fix or promotion, is applied only through the button on its preview card. An approval typed in chat does not apply it. One setting changes this:

```bash
MERCHANT_REQUIRE_HOST_APPROVAL=0
```

With that value set, an approval given in chat is allowed to apply the change. Leave it unset and the preview card's button stays the way changes are applied.